# Decision guide: where and when to accept the Platform Zero Data Retention terms

A company that offers zero data retention (ZDR) on Claude models to its own customers ("end customers") needs an admin to accept Anthropic's Platform Zero Data Retention terms. Four questions settle where the acceptance happens and what must come before it.

**Do you offer ZDR from several organizations that are linked in the Verification Portal?**
Accept a single time, in an organization on the Claude API. The acceptance reaches every linked organization set to **Customer use**. HIPAA-ready organizations are the exception and aren't covered by it.

**Are those organizations unlinked?**
You have two options:

- Keep them separate, and accept the terms in each organization.
- Check for reasons to wait, link them at portal.anthropic.com/linked-accounts, and accept once.

Make this choice before linking anything, since a link is not something you can undo yourself.

**Do you have Legacy ZDR?**
In that case acceptance in the portal takes effect broadly. It turns on access with ZDR to the models that your terms cover, and the access extends to every workspace without 30-day retention in the organizations serving your end customers. Read up on separating eligible traffic before the admin accepts.

**Is the traffic on a cloud platform?**
Contact your Anthropic account team ahead of acceptance, whichever cloud platform it is, because the team might have access to set up. Treat ZDR as unconfirmed there until the team says that it is on. Claude Models on Google Cloud (Google managed) needs extra attention: accepting can give ZDR to an entire linked Google Cloud project, so look into keeping ZDR off a project first if that isn't the scope you intend.